`client.organization.invites` is where the Python SDK keeps the Claude Admin API's three organization invite operations. `create(email=..., role=...)` sends an invite. `list(limit=10)` shows pending, accepted and expired invites. `delete("invite_...")` deletes one invite and returns an object with its `id`. Inviting a member counts as a sensitive action, and by default a Claude Console organization accepts only an access token with the `org:admin` scope for it.

```python
client = anthropic.Anthropic()

deleted_invite = client.organization.invites.delete("invite_015gWxHNr6h6TdRPZTmuCGnn")

print(f"id: {deleted_invite.id}")
```